**Q: If I set `graph_client_id` to our own app in the Claude Office add-in manifest, our bootstrap endpoint starts getting a token with scopes in it, doesn't it?**

No, it changes the audience only. By default the add-in requests its Entra token as Anthropic's multi-tenant app (`c2995f31-…`), so the `aud` claim is that app's GUID. Setting `graph_client_id=<your-app-guid>` makes `aud` match an app registered in your own tenant. With that key alone, though, what reaches your bootstrap endpoint is still an ID token, and it has no `scp` claim. Getting `scp` takes an access token, which you request with `entra_scope`. Note also that the consent command in the claude-for-msft-365-install plugin covers only Anthropic's default app, not yours.